**Cost reporting is no help for sizing our Priority Tier renewal. Where can I see how many tokens the commitment actually served?**

Look at the usage endpoint of the Usage and Cost Analytics API (beta), `GET /v1/organizations/analytics/usage`. Requests that your commitment covers are reported there with `service_tier: "priority"`. The cost endpoint prices their tokens at zero because the commitment has already covered them, which is why it tells you little here. In Python, group by tier:

```python
import anthropic

client = anthropic.Anthropic()

rows = client.beta.organization.analytics.usage.list(
    starting_at="2026-09-01T00:00:00Z",
    ending_at="2026-10-01T00:00:00Z",
    group_by=["service_tier"],
)

for row in rows:
    print(f"{row.group.service_tier}: {row.usage.total_tokens}")
```

The `priority` row is the committed traffic. Requests beyond your committed capacity are served and priced at the standard tier instead.